# Troubleshooting: no cache read after speculative warming on the Claude API

**Symptom.** A Python application uses speculative prompt caching, sending its large context to the Claude API while the user types, yet the answer starts no sooner.

**Look at the usage fields.** A response reports its prompt cache behavior in `response.usage`, where `cache_read_input_tokens` and `cache_creation_input_tokens` sit next to `input_tokens` and `output_tokens`.

```python
print(response.usage.input_tokens)
print(response.usage.output_tokens)
print(getattr(response.usage, 'cache_read_input_tokens', '---'))
print(getattr(response.usage, 'cache_creation_input_tokens', '---'))
```

Zero cache read tokens together with a large cache creation count means that the request carrying the question loaded the context itself.

**Check the timestamp.** The Claude Cookbook example of this pattern (May 15, 2025) opens its cached context text with the current time:

```python
f"""
Current time: {datetime.datetime.now().strftime("%Y-%m-%d %H:%M:%S")}
Source to Analyze:
"""
```

That line is there to prevent separate runs from sharing a cache. A second run of the example is therefore not meant to read what the first run cached. An application that borrowed the line and builds the context message twice, once for warming and once for the question, can end up with two different timestamps. Build the message once and reuse it.

**Check how the question is attached.** In the Cookbook example, the question goes onto a deep copy of the initial context message, as a separate text block placed after the block that has `cache_control`:

```python
full_message = copy.deepcopy(initial_message)
full_message["content"].append(
    {"type": "text", "text": f"Answer the user's question: {user_question}"}
)
```

The context block stays exactly as it was when warming sent it. Compare this with application code that merges the question into the context string, which changes the text of the marked block.